**How to have Claude read a bug-report screenshot through the Files API (Python)**

A support tool receives PNG screenshots and wants `claude-opus-5-6` to describe what each one shows. With the Files API, the picture is stored first and then named by ID in a Messages API request. You need Anthropic Python SDK 0.124.0 or newer. No beta header is sent, and the feature is unavailable on Amazon Bedrock and Google Vertex AI.

**1. Store the picture.** Give `file` a three-part tuple: the filename, the file opened in binary mode, and the content type.

```python
import anthropic

client = anthropic.Anthropic()

image_file = client.files.upload(
    file=("screenshot.png", open("screenshot.png", "rb"), "image/png"),
)
```

**2. Send the question and the reference together.** Both go in the `content` list of one user message.

```python
response = client.messages.create(
    model="claude-opus-5-6",
    max_tokens=16000,
    messages=[{
        "role": "user",
        "content": [
            {"type": "text", "text": "Which error is visible in this screenshot?"},
            {"type": "image", "source": {"type": "file", "file_id": image_file.id}},
        ],
    }],
)
```

The second block has the key `type` at two depths, and they answer separate questions. At the top level, `type` declares what kind of block this is: `"image"` here, or `"document"` if the attachment were a PDF or text document. Nested in `source`, `type` declares where the content comes from, and for a stored file it is `"file"` with a `file_id` beside it.

**3. Pull out the answer.**

```python
text = next((b.text for b in response.content if b.type == "text"), "")
```

This picks the first text block in the response. If there is none, `text` becomes an empty string and no exception is thrown, so the tool can check `if not text:` and flag the ticket for a person.